**On-call runbook: a Managed Agents session went idle with a short answer**

*Use this entry when* a Managed Agents session stops partway through its work and the dashboard marks the turn as complete. A safety classifier may have refused the turn. Refusals in Managed Agents (beta, on the Claude API and Claude Platform on AWS) are always on.

**Step 1. Find the idle event.** A refused turn ends, and the session goes idle. Locate the `session.status_idle` event for that turn in the session's stream.

**Step 2. Read two fields.** Note `stop_details.type` and `stop_reason.type` on that event. If either one equals `"refusal"`, record the turn as refused. The two fields don't need to agree.

**Step 3. Don't close the alert because of `"end_turn"`.** A refused turn can carry `stop_reason.type` `"end_turn"`. When you see that value, look at `stop_details.type` before you decide.

**Step 4. Don't close the alert because of `null`.** Every turn that wasn't refused has `stop_details` set to `null`, but some refused turns have it too. An empty `stop_details` therefore proves nothing, and `stop_reason.type` still has to be read.

**Step 5. Inspect the dashboard's rule.** If its code compares only `stop_reason.type` with `"refusal"`, it can label refused turns as finished whenever they report `"end_turn"`. File a fix that tests both fields and tolerates a `null` `stop_details`.

**What to record in the ticket:** the value of `stop_reason.type`, whether `stop_details` was `null`, the value of `stop_details.type` if present, and which field identified the refusal.